**`stop_reason` in a recovery function**

`stop_reason` tells an application what to do after a Claude Messages API reply fails its own answer check. With `max_tokens`, the response might contain no `text` block, so raise the limit and resend. With `refusal`, Claude declined, and the request can be retried on another model. Any other value calls for resending or reporting the failure. A Python sketch:

```python
def next_step(stop_reason):
    if stop_reason == "max_tokens":
        return "raise max_tokens and send again"
    if stop_reason == "refusal":
        return "retry on another model"
    return "send again or report the failure"
```